A bakery chain's developer ships a "daily prep" command that is only a Markdown file with a slot for a user argument. He wrote no script, so he expects the mildest classification, but the version comes back `privileged`.

The Plugins API for Claude Enterprise sets `reach`, its summary of how far a version extends, to `privileged` when a version is not `remote` and one of its skills or commands contains shell-command syntax below the frontmatter. The literal syntax is not the only trigger: text that an argument or a plugin option can turn into such a command counts as well, so the text around that slot is what he should inspect.

The rule exists because Claude Code can run such a command before it sends the text to Claude. The command runs wherever the member's session runs, which may be the member's own computer.